# Troubleshooting: a Messages API request moved from the Claude API to Google Cloud

**Situation.** A curl call to the beta Create a Message endpoint (Messages API) worked against `https://api.anthropic.com/v1/messages`. It was copied to Google Cloud and does not work there. Compare it with Anthropic's sample for your Google Cloud option, point by point.

**Check the token.** The direct Claude API sample sends `Authorization: Bearer $ANTHROPIC_API_KEY`. The samples for both Google Cloud options, Anthropic managed and Google managed, keep the `Authorization` header but fill it with an access token printed by gcloud from application default credentials.

**Check which option the host belongs to.** On `claude.googleapis.com` (Anthropic managed), the version and model stay as they were on the direct API: the header `anthropic-version: 2026-10-21` and the body field `"model": "claude-opus-5-5"`. On `aiplatform.googleapis.com` (Google managed), both items move.

**Check the model on Google managed.** The model ID belongs at the end of the URL, followed by `:rawPredict`. The sample body carries no `model` field.

**Check the version on Google managed.** The sample has no `anthropic-version` header and states the version in the body as `anthropic_version`.

A Google-managed request with these points applied looks like this:

```bash
curl https://aiplatform.googleapis.com/v1/projects/$ANTHROPIC_VERTEX_PROJECT_ID/locations/global/publishers/anthropic/models/claude-opus-5-5:rawPredict \
    -H 'Content-Type: application/json' \
    -H "Authorization: Bearer $(gcloud auth application-default print-access-token)" \
    --max-time 600 \
    -d '{
          "anthropic_version": "2026-10-21",
          "max_tokens": 1024,
          "messages": [{"content": "Hello, world", "role": "user"}],
          "stream": false
        }'
```